Getting restored data into service on a Docker Compose stack of self-hosted Claude Managed Agents means changing two database names and then refreshing the query planner's statistics. For the names, `psql` connects to the `postgres` database:

```bash
docker compose exec -T postgres sh -c 'psql -U "$POSTGRES_USER" -d postgres -c "ALTER DATABASE $POSTGRES_DB RENAME TO ${POSTGRES_DB}_upgraded" -c "ALTER DATABASE ${POSTGRES_DB}_restored RENAME TO $POSTGRES_DB"'
```

For the statistics, it connects to `$POSTGRES_DB`, which by then holds the backup's data, and runs `ANALYZE`:

```bash
docker compose exec -T postgres sh -c 'psql -U "$POSTGRES_USER" -d "$POSTGRES_DB" -c ANALYZE'
```

Together, these two commands make up the database swap.